**My understanding is that fetching a CAISey-cited page in Claude for Financial Advisors doesn't start a new CAISey conversation. Correct?**

Correct. To show a page that CAISey cited, Anthropic's Claude for Financial Advisors plugin has Claude call the CAIS tool `render_citation_page`, and that call asks CAISey nothing and opens no thread. Claude passes it two values, a `session_id` and a `citation_id`, both taken from the document the advisor is asking about. The `citation_id` comes from the bracketed CAIS citation, and the `session_id` is the last part of the session link for the thread that produced the citation. What comes back is the cited pages as images.